**The managed profile and the corporate launcher setting**

A device's managed profile holds Claude Desktop on 3P settings that users can't change. Setting `claudeCodeProcessWrapperEnabled` there keeps users from turning off the corporate launcher, the organization's program that starts Claude Code for Code sessions. The key goes in the same profile as the other app-behavior keys that the organization uses. One more step applies when the profile sets any key that isn't an app-behavior key: the administrator also needs to keep the device on its managed profile.